To cut memory use, a payments-terminal maker is rewriting a Java sidecar in Rust. One routine reads all members of the company's Anthropic organization, and the engineer wants to know how much of it survives the move.

Most of the shape does. Java and Rust both reach Claude Platform's Admin API, the organization-management interface, through a chain of method calls: `client.beta().organization().users().list(...)`. Two details change, namely how the parameters are built and how the paging helper is spelled.

Java uses a builder and `.autoPager()`:

```java
var params = UserListParams.builder().limit(10).build();
for (var user : client.beta().organization().users().list(params).autoPager()) { /* ... */ }
```

Rust constructs the parameters directly and uses `.auto_pager()`:

```rust
client.beta().organization().users().list(UserListParams::new().limit(10)).auto_pager()
```

The Rust project also needs `cargo add anthropic --features admin`. In Rust, applying `.await` to the list call in place of `.auto_pager()` returns only one page of members.